**Should I export the diagrams as separate images?**

*Hi! I have an engineering spec as a PDF, and the interesting bits are wiring diagrams and a few plots. Before I write a script to crop them all out, is that even necessary?*

You can ask about them with the PDF alone. The Claude API renders each page of the PDF as an image and gives it to the model, so charts, diagrams and other non-textual content are available for questions. All active models, such as `claude-opus-5-6`, support PDF processing and can draw on both the text and the visuals when answering. A prompt like "Compare the plot on page 12 with the tolerances described in the text" uses both at once.

The limitations of Claude's other vision tasks carry over to PDFs.